**Q: After every planning cycle I spend hours retyping meeting notes and spec documents into Jira. Can the Atlassian MCP plugin take any of that off my plate?**

Both chores are workflows that the Atlassian MCP plugin automates, according to its listing in the Claude marketplace. The plugin, which links Claude Code to Atlassian Cloud products, can convert meeting notes into Jira tickets. It can also turn specification documents into organized backlogs with proper Epic hierarchies, meaning an Epic with child tickets beneath it. Two of the listing's sample prompts match these jobs: "Create Jira tasks from these meeting notes" and "Convert this spec document into a backlog with an Epic and child tickets".